When the Claude API refuses an attempt to add an OpenTelemetry destination (the OTLP endpoint and authentication settings for exporting spans) through the Admin API, check which credential the request carried. Destination changes sent with a Console Admin API key are rejected every time. Any other API key is also turned away under the default behavior. Two credentials do work on the Claude API: a CLI session in which you signed in as an admin, and an `org:admin` token for a service account with the admin role.